`workspace_api_key_limit_exceeded` is returned by the Claude API's Enable API Key endpoint (`POST /v1/organizations/api_keys/{api_key_id}/enable`) with HTTP status 400. It signals that the workspace has reached its limit of active API keys. The code appears in `error.details.error_code`, and it is separate from `org_api_key_limit_exceeded`, which refers to the organization's limit.